**Q: I keep citing TEKS codes when I ask Claude for Teachers for reading lessons. I assume the lesson-plan skill is supposed to pick up my state from that. True?**

Yes. The ELA (English language arts) reference of the `k12-lesson-plan-creation` skill, in anthropics/k12-teacher-skills, tells Claude to scan the conversation for a state signal before asking anything. A signal can be a state name, a state-specific code such as TEKS, SOL, OAS or CA-CCSS, or a statement like "I teach in [state]." When Claude finds one, it is to store the state, pass it as the jurisdiction in the standard lookup in the Learning Commons Knowledge Graph (the connector that supplies academic standards), and update the default standard framework to match that state.